**`merge_page` for watermarks in pypdf**

`page.merge_page(watermark)` is the pypdf call that the research-agent demo's `pdf` skill, in the anthropics/claude-agent-sdk-demos repository, uses to add a watermark. The watermark is the first page of a separate file, loaded with `PdfReader("watermark.pdf").pages[0]`. Every page of the document is merged with it and added to a `PdfWriter`, and the result is saved with `writer.write(output)` to a file opened in `"wb"` mode.

```python
from pypdf import PdfReader, PdfWriter

# Create watermark (or load existing)
watermark = PdfReader("watermark.pdf").pages[0]

# Apply to all pages
reader = PdfReader("document.pdf")
writer = PdfWriter()

for page in reader.pages:
    page.merge_page(watermark)
    writer.add_page(page)

with open("watermarked.pdf", "wb") as output:
    writer.write(output)
```